**We haven't turned on customer-managed keys, so why is the Claude Tag API blocking Bundle changes with `cmek_not_ruled_out`?**

Active use isn't the only trigger. The code covers three situations: your organization uses customer-managed encryption keys (CMEK), it is approved for them, or it has a setup in which Anthropic can't rule CMEK out. One of its two messages reflects that uncertainty with the words "may use":

```text
this API stores no {credential or domain} for an organization that may use customer-managed encryption keys
```

The status is `400`, and the refused changes match those for `cmek_operation_unsupported`: adding repositories or plugins, and adding or updating credentials or domain entries. Your Anthropic account team can tell you what your organization can change. The Claude Tag API is in beta and serves Claude Enterprise organizations only.